`references/tau2-bench.md` is the tau2-bench companion file in the `eval-audit-and-sweep` skill from Anthropic's "Picking the Right Model" workshop. With it, Claude already knows which 20 stratified airline `--task-ids` to use. The file also says exactly where to patch `llm_agent.py` so that `thinking` and `output_config.effort` can be injected through environment variables.